Before approving a new integration, Tunde, an engineering lead, wants a list of every action a chat assistant could take against his team's hosted agents.

The MCP server quickstart for Claude Managed Agents (`managed-agents/mcp-server-typescript` in Anthropic's claude-quickstarts repository) exposes nine tools over MCP, the protocol through which Claude Desktop, Claude Code or claude.ai call them. Eight are straight 1:1 wrappers of Managed Agents endpoints:

- `list_agents`
- `get_agent`
- `create_session`
- `send_message`
- `interrupt`
- `get_session`
- `list_events`
- `archive_session`

Because each of these maps to a single endpoint, Tunde can review them as the raw agent and session operations they wrap. The ninth tool, `wait_for_idle`, is the exception. It is a shim that streams a session until the agent's turn finishes, and it has no matching endpoint of its own.